**Submitting an agent's result through a tool**

A submit tool, in an agent built on the Claude API, is a tool that the model calls in order to hand over its final answer. The tool's schema is the output itself: the fields that it defines are the fields of the answer. Among the ways to shape an agent's output, this one is the tightest. Shape matters for latency because Claude writes tokens sequentially, and fewer of them means an earlier finish. A schema can omit content the task needs, as any output shape can, so check the results on an eval.